The instructions for a Claude-powered football match-recap writer ask for a neutral tone, while the grading rubric awards points for dramatic, fan-style language. Recaps that obey the instructions keep failing, and the developer is tempted to pad the prompt with more examples.

Under the root-cause sorting that the `/claude-api hillclimb` workflow runs when tuning against a fixed eval stalls, this is grader disagreement. The bucket has two tells: the output looks correct to the reader but the grader marks it wrong, or the prompt and the rubric ask for different things. In either case the grader gets fixed, not the content of the artifact being tuned. After the fix, every variant is re-graded in place from its stored outputs, and old and new grades are compared before overwriting, to see whether the ranking of variants still holds.